# Briefing for new owners: the Claude Enterprise IP allowlist

A Claude Enterprise organization has an IP allowlist of its own. It is a list of IP ranges from which the covered apps may be used. If a user's sign-in is stolen, an attacker outside those ranges finds it much harder to use.

**Who configures it.** Owners and primary owners can set up the list in settings. It can also be changed from your own systems with the Admin API.

**Whom it affects.** The list applies to the entire organization, and that includes the owners who configure it. Anthropic checks the public IP address of every covered request against the list and denies those that aren't allowed.

**Apps inside its reach.** Users outside the list lose access to the organization in:

- Claude in a browser, the desktop apps, and the mobile apps
- Claude Code, when users sign in with their Claude account
- Claude in Chrome, the Office add-ins, Cowork, and Remote Tools

Connectors and artifacts in those apps are included. The exception is any artifact that a user shared outside the organization.

**Apps outside its reach.** The list doesn't cover Claude Design, Claude in Slack, or Claude Academy.

**Keys.** An Enterprise Admin API key has no expiration. An allowlist limits where a key works and has no effect on how long it works, so it doesn't change that.

**Status and terms.** IP allowlisting is a beta feature, available under your agreement with Anthropic, such as the Commercial Terms of Service and the Service Specific Terms. Expect that settings and behavior may change during the beta.